**Cache breakers and what does not count as one**

A cache breaker is something in a request that stops a Claude API prompt cache from being reused, such as dynamic content sitting above the cache breakpoint. Breakers call for a fix. Misses that come from concurrent batch requests do not belong in this category and are not a defect to repair. The same restraint applies to the cache as a whole: when it already reads well, a cost review should leave it unchanged.